**Reading schema-constrained responses from Claude Opus 5.6**

Two Claude API features make output follow a JSON schema. Structured outputs constrain the JSON that Claude writes as its answer, and strict tool use constrains the input of a tool marked `strict: true`. Each Messages API response also carries a stop reason, a value that says why generation ended.

On Claude Opus 5.6, a response occasionally fails to match its schema, and it can then carry the stop reason `schema_enforcement_failed`. Amazon Bedrock reports this case as an error instead. Claude Opus 5.5, earlier Opus models, Claude Sonnet 5.5, and Claude Sonnet 5 never return this value, so code written for them needs the latest SDK version and an updated response reader.

The reader looks at the stop reason before anything else. A JSON output is usable only when the reason is `end_turn`, and tool calls are run only when it is `tool_use`. At `schema_enforcement_failed`, the reader throws the response away and tries again, with a cap on the number of attempts.

Next comes the question of where the data is. A Claude Opus 5.6 response can contain more than one `text` block, and an earlier one can hold unfinished JSON. The JSON output is therefore taken from the last `text` block. Within the parsed object, values are looked up by key. Optional fields have no fixed order, and neither does any field of a strict tool's input.

The SDK helper needs protection too. In Python and TypeScript, `client.messages.parse()` can raise a JSON error, so the call belongs inside error handling that catches parse failures.